**Type mismatch when echoing a beta response in C#**

Copying blocks from `resp.Content` straight into the next request fails on types when `resp` is a `BetaMessage` from the Claude API's beta endpoint. The Anthropic C# SDK keeps the two directions apart, using one union for what the API returns and another for what the caller sends. Neither an assignment nor a `.ToParam()` call bridges them, since the response type is not assignable and that method is not offered in C#. The incoming type is `BetaContentBlock`, the outgoing type is `BetaContentBlockParam`, and the conversion goes through JSON:

```csharp
var content = resp.Content.Select(b => new BetaContentBlockParam(b.Json)).ToList();
```